Audio separated by participant in Zoom RTMS is option 2, `AUDIO_MULTI_STREAMS`, and all audio combined is option 1, `AUDIO_MIXED_STREAM`. For video, option 3, `VIDEO_SINGLE_ACTIVE_STREAM`, shows the active speaker, while option 4, `VIDEO_SINGLE_INDIVIDUAL_STREAM`, is the video stream of one manually selected participant. The Zoom plugin's `rtms` skill in the anthropics/knowledge-work-plugins repository collects these four choices in the `MEDIA_DATA_OPTION` enum.